**Why an existing Claude account can become unreachable without being deleted**

An employee with a Free, Pro, Team, Max or Ultra Claude account on a company's verified domain may lose access to it after the company adopts single sign-on (SSO). The account still exists, since nothing was deleted. Access is blocked because login must go through SSO and the employee was never added to the company's SSO application. This lockout happens when the organization has turned on "Require SSO for Claude"; with that setting off, the employee could still enter through "Continue with email".